Didn't she already answer this? A developer at a car rental company, who integrates a vendor's Claude-based fleet-notes tool, recalls saying who uses the firm's AWS account. A colleague warns that a similar question returns later.

Both are right. For Enterprise Frontier Safeguards (EFS, in beta) through a vendor, Anthropic's Verification Portal raises internal use versus customer use at two points. During the application, it can ask when a cloud account is linked, and changing that answer later can take a support request. After approval, EFS setup asks how each organization is used, and a company can't undo selecting **Customer use** by itself. She checks the EFS setup guide's definitions of the two terms and settles every account's and organization's answer beforehand. Through the vendor, approval covers only the company's internal use, and the application asks the company to confirm that.